**401 `authentication_error` with a customer's access token**

In Claude Platform linked billing, a beta feature for billing Claude API requests to a customer's Claude organization, a 401 `authentication_error` on a request that uses the customer's access token says that the token no longer works. There are three possible causes: the token expired, a refresh replaced it, or it was revoked. Send the request again with the newest access token that you hold for the customer, or refresh the customer's OAuth tokens.